**How to earn and share the completion badge for AI Fluency for Small Businesses**

On Claude Academy, the course AI Fluency for Small Businesses awards a completion badge to learners who pass its final quiz. The steps below lead from the end of the course to a link that you can send to someone else.

1. **Go to the course quiz.** It is the final quiz of AI Fluency for Small Businesses and comes at the end of the course.
2. **Set aside a few minutes.** Claude Academy lists the quiz at 5 minutes.
3. **Answer the questions.** There are 7 of them.
4. **Score 80% or higher.** That is the passing mark. A score of exactly 80% meets it, and a score under 80% does not.
5. **Look in your account.** Once you pass, the completion badge is added there, and you can view it.
6. **Share the link.** The badge comes with a verifiable link, which you can share from your account.

The order matters in one respect: passing comes before the badge. The badge is added after you have reached 80% or more on the 7-question quiz, and your account is the place both to see it and to share its verifiable link.